Leila manages a small theater and likes to know exactly what an add-on can do before she turns it on. She keeps her journal in solstone, an open-source personal journal platform, and wants the full list of tools Claude gets once the journal is connected.

The solstone connector for Claude provides 13 tools, named in its Claude marketplace listing:

```
fetch
get_activity_sources
get_entity
get_transcript
get_week
list_activities
list_entities
list_facets
list_transcripts
recall_memory
save_memory
search
suggest_correction
```

The listing describes the work in everyday terms as well: with the connector, Claude can look someone up before a meeting, catch up on a project, find what was said in a conversation, and save a note in the journal when asked to remember something. According to solstone, every request Claude makes shows up in the journal.